**`handoff_request` in claude-for-legal**

A `handoff_request` is what a named agent in the managed-agent cookbooks of Anthropic's anthropics/claude-for-legal repository emits in its output when it needs another agent, because named agents never call each other directly. For example, `launch-radar` may surface a launch that needs a full review memo. The script `scripts/orchestrate.py`, or the team's own event bus, then routes the request to the target session as a new steering event (a message directing that session). The reference script hard-allowlists targets and schema-validates payloads.